# Four mistaken beliefs about Plugins API scopes

Scopes decide what a key may do with the Plugins API, which serves Claude Enterprise organizations. These assumptions sound reasonable and are wrong.

**"The write scope is the superset."** `write:plugins` unlocks the `POST` and `DELETE` side: new plugins, new versions, served-version changes, deletions, adding or removing installation settings, a marketplace's default, and marketplace validation. Reading is not on that list, and the scope does not provide it.

**"Plugin data always needs a dedicated plugins key."** While the Compliance API is on, `read:compliance_org_data` opens every Plugins API `GET` endpoint. This is the Compliance API's scope for effective settings and for organization metadata, meaning names, types, roles, and groups. A Compliance Access Key can thus list plugins by itself.

**"A Compliance Access Key that reads plugins can also check a marketplace."** `read:compliance_org_data` grants neither marketplace validation nor any write. Validation comes with `read:plugins` or `write:plugins`.

**"A parent-level key sees only shared, organization-owned content, and each download is logged."** Some companies link several Claude organizations under one parent organization. A `read:org_audit` or `read:compliance_org_data` key bound to that parent can fetch the files of plugins in members' personal marketplaces, in any organization beneath it that has access to the Plugins API. The request names the organization with `organization_id`:

```http
GET /v1/organizations/plugins/{plugin_id}/versions/{version}/content?organization_id=<organization UUID>
x-api-key: <parent-bound key>
anthropic-version: 2026-10-21
```

The Compliance API Activity Feed is able to record a download like this one, but a record may be absent.